**How did Anthropic itself describe Claude Sonnet 3.5 at launch? I want the exact wording for a retrospective talk.**

The Claude Platform release note dated June 20, 2024 called Claude Sonnet 3.5 "our most intelligent model yet." The same note announced that the model was available across the Claude API, Amazon Bedrock, and Vertex AI.

Put the date next to the quote on your slide, because the phrase described Anthropic's models as of June 20, 2024. The date also prevents a mix-up: Anthropic used the same words on October 22, 2024, when it announced an upgrade to Claude Sonnet 3.5 on the Claude API. For the original launch, June 20, 2024 is the one to cite.